A `failed` state on the `upstream` check, inside a `not_ready` readiness answer from self-hosted Claude Managed Agents, means the Claude API rejected your Claude API key. Correct `ANTHROPIC_API_KEY` in `.env` and restart from the terminal used for Compose. One catch applies: Compose takes the shell's `ANTHROPIC_API_KEY` over the one in `.env`, so clear the shell's value first if it has one.

```bash
unset ANTHROPIC_API_KEY
docker compose up -d
```